**Q: Someone told me Claude Code has had a native Windows ARM64 build since 2.1.41. True? And what else was in that release?**

That's correct: Claude Code 2.1.41 added native binary support for Windows ARM64, identified as win32-arm64. The release also added three CLI subcommands for authentication:

```bash
claude auth login
claude auth status
claude auth logout
```

It introduced a guard against launching Claude Code inside another Claude Code session, too. Other items in 2.1.41 included better model error messages, with fallback suggestions, for Bedrock, Vertex and Foundry users, and an improved prompt footer layout in narrow terminals.